**Claude already built my knee routine. My PT wants to know how it's been going each week and I never remember the details. Any help there?**

Ask Claude, as a follow-up in the same conversation, for an Excel progress tracker. It can build a spreadsheet with columns for the date, sets and reps for each exercise, pain level before and after on a 1-10 scale, notes on how the session felt, and any modifications you made. It can also add a summary sheet that calculates weekly totals and shows progress trends over time. A structured log like that makes patterns easy to spot and gives you something concrete to share with your physical therapist.